A pharmacology lecturer is looking for marketed small proteins with a complicated history, to show students that reaching the market is not the end of a drug's story. The developability reference panel of the Binder Gauntlet back-tests, in Anthropic's life-sciences GitHub repository, includes four such cases. Their statuses come from public record (labels and company statements) and were not re-verified for that page.

Aprotinin is marketed and was suspended for some years after a safety trial. Desirudin, which is hirudin variant 1, was marketed and later commercially discontinued. Ecallantide, an engineered Kunitz domain, is marketed with an anaphylaxis warning on its label. Brolucizumab, a single-chain Fv, is marketed with a post-marketing immunogenicity and retinal-vasculitis signal. The page adds that its failures and safety cases failed for reasons no sequence descriptor measures.